About a month separated concept from customer-facing document creation at Box, a timeline that Anthropic's case study says would not have been possible building from scratch. Skipping an in-house build of document generation saved the company months of development work, and the effort freed from infrastructure was put toward making its agent useful within enterprises. The agent is the Box Agent, and the route Box took to that schedule was the Claude Skills API.